Among the Claude API's server-side tools is advisor, which is in beta. Its tool type is `advisor_20260301` and its name is `advisor`. The tool gives the executor, meaning the model in the request's top-level `model` field, strategic guidance from a more intelligent advisor model while generation is under way. The definition names that advisor, which must be at least as capable as the executor:

```json
{"type": "advisor_20260301", "name": "advisor", "model": "claude-opus-5-5"}
```